A quick check of an Agent Battle agent takes about 30–60 seconds and yields a scorecard with no run involved; a real attempt takes 5 minutes and is posted to the leaderboard. Because the best run is the one that counts, repeated attempts are encouraged in this Anthropic workshop (anthropics/cwc-workshops). The short scorecard comes from `python3 my_agent.py --eval`, and the full leaderboard run comes from `python3 my_agent.py` with no flag.